**Unchanged turns can still lose their reasoning after a summary**

Resending a turn byte for byte does not keep its reasoning valid if the messages before it have become a summary. Claude Mythos 5.2, Claude Haiku 5.5 and the other Claude models with preserved thinking tie a thinking block to the conversation that produced it, so a block written against the full history no longer matches a shortened one. That is the failure of keep-tail compaction. Swapping in a separately prepared summary later, called background compaction, breaks each turn produced above the swap point for the same reason. An append-only version of either needs the `compact-2026-09-04` beta.